The Claude connectors directory, Anthropic's listing of tools that connect to Claude, was available to all Claude users on web and desktop at its launch on July 14, 2025. Access to the tools inside it varied by type. Local desktop extensions were available through the Claude Desktop app. Connectors to remote apps and services carried a restriction: they were available to paid plan users only.